`ReviewExpiryDays` is the CloudFormation setting that extends how long an Amazon S3 Case bucket in Enterprise Frontier Safeguards (beta) keeps Safety Cases (Anthropic's requests to investigate messages), Safety Notices and your responses. The Terraform equivalent is `review_expiry_days`. Set it when you deploy the setup file if the default of 2,555 days is too short. The value has a second effect: once one of these files expires, is replaced or is deleted, it remains as a noncurrent version for up to that number of days.